On a build machine for a language-learning app, test calls to Claude keep using an old key someone exported months ago, although AWS credentials are configured in `~/.aws/credentials`.

The beta SDK client for Claude Platform on AWS resolves authentication in a fixed order. With the Python names, it is:

1. `api_key` argument, sent as an `Authorization: Bearer` header
2. `aws_access_key` plus `aws_secret_key` arguments, using SigV4 (AWS Signature Version 4 signing)
3. `aws_profile` argument, using SigV4 with the named profile
4. `ANTHROPIC_AWS_API_KEY` environment variable, sent as an `Authorization: Bearer` header
5. Default AWS credential provider chain, using SigV4

The exported key sits at step 4, and the shared credentials file is read as part of step 5, so the key wins. The developer can unset the variable or pass a constructor argument, which outranks it:

```python
from anthropic import AnthropicAWS

client = AnthropicAWS(aws_profile="ci", aws_region="us-west-2")
```